`read_only`, applied to a memory store in a self-hosted Claude Managed Agents sandbox (beta), blocks uploads rather than local edits. The worker's `write` and `edit` tools refuse paths under the store's directory, the worker uploads nothing from it, and the memory store endpoints reject writes made with the session's `secret` (`Secret` in C# and Go). Commands run through `bash`, along with custom tools or MCP servers served from the sandbox, can still modify the local copy.